**Six tools with a shared prefix in a Claude plugin**

Six of the 13 tools in one Claude marketplace plugin carry the same prefix, `freee_api_`. Five of them end in get, post, put, patch and delete, giving `freee_api_get`, `freee_api_post`, `freee_api_put`, `freee_api_patch` and `freee_api_delete`. The sixth is `freee_api_list_paths`. Together they belong to the freee plugin, which lets users draft, register and analyze data across freee products through conversation with Claude.